A bike-accessories seller named Devin is training a new assistant and wants to explain, in order, what happens when an unhappy buyer's request for their money back gets passed to Claude. The refund-request example in the ticket-deflector skill, from Anthropic's Small Business plugin, lays out that order with sample data. Once the owner forwards the customer's email, the transaction is looked up in PayPal, and then the contact is looked up in HubSpot. A reply is drafted next and shown to the owner for review. The owner approves the draft, and a separate request for approval of the refund follows. After that, the reply goes out via Gmail and a note is logged in HubSpot. A short report closes the run. Devin can point out that both lookups come before any drafting, and both approvals come before the email is sent.